Claude Academy's course "AI Fluency for Creative Work" states two limits as a key takeaway of its Description and Discernment lesson. AI cannot serve a creative practice that you have not described. You cannot evaluate output against standards that you have not made explicit. The lesson addresses both limits: it has you describe what you make, how you make it, and how you work, and then convert those descriptions into explicit standards.